Owen, a graduate student, runs simulations whose output files take days to produce. He is glad to let Claude Code work through his analysis scripts, but for a couple of tools he wants to be consulted every single time before Claude uses them.

Ask permissions fit this need. Claude Code, Anthropic's agentic coding tool for the terminal, added them in version 1.0.72. With an ask permission, a user has Claude Code always ask for confirmation before using specific tools. The rule covers the tools the user picks, so Owen can single out the ones that worry him. He configures it with the command:

```
/permissions
```

Once Owen has set those tools to ask, Claude Code requests his confirmation each time it is about to use one of them.